**How to get started with MCP tunnels in the Claude Console**

MCP tunnels link Claude to MCP servers that run inside a private network. The steps below reflect the feature as Anthropic described it in the Claude changelog on May 19, 2026, when it became available as a research preview with a Beta label.

1. **Check the account type.** Anthropic listed the research preview under the API account type.

2. **Confirm where the MCP server lives.** Tunnels are meant for MCP servers located inside the organization's private network. With a tunnel, Claude connects to such a server without the organization opening inbound ports (ports that accept connections from outside) and without the service being exposed to the public internet.

3. **Request access.** The research preview is gated by a request. Anthropic's announcement states this directly: "you need to request access."

4. **Involve an organization admin.** Managing tunnels is a job for organization admins, so a developer who wants Claude connected to an internal MCP server and who is not an admin will need to work with one.

5. **Find the page in the Claude Console.** Tunnels are managed in the Claude Console, where MCP tunnels appears as an entry under Manage. The screenshot published with the announcement shows an MCP tunnel page that displays the tunnel's domain, with MCP tunnels selected under Manage.